Start with the baseline run of an eval for a Claude API application and note how many cases it covered (n) and how many times each was actually repeated (R). On the metric you intend to improve, work out the paired-difference 95% confidence interval for that n × R, then take its half-width. A baseline that ran with two reps gets the calculation at two reps, whatever count is planned for later. The resulting value is the eval's noise floor.